Files that sit on a lab machine, server, or cluster can be used by code in place, which a Claude Science user gets by connecting that machine as their own compute. Working in place doesn't keep everything out of the chat, however. Content that Claude reads or copies from the connected machine is saved with the chat, and so are the code's printed output and the figures and previews of newly made files.